The tuning budget for a Claude-powered podcast show-notes generator has run out, and the developer's leftover ideas live only in his scratch file. His manager will likely ask whether more gains are possible.

An eval hill-climb report (the hand-back from the `/claude-api hillclimb` loop of rerunning a fixed eval after each change) answers that question before it is asked. It lists the concrete levers still on the table. Typical entries note that `effort=medium` looked promising on latency but the prompt wasn't re-tuned for it, that the `summarize` tool description is still vague, or that the judge, the model grading the outputs, could move to `claude-sonnet-5-6`. The list also includes anything that seemed to need a bigger change than the target allowed. The developer turns his scratch notes into specific entries of this kind and puts them in the report.